Dollar figures disappear from the **Desktop usage** page when an administrator clicks one member's row to see only that person's Claude Desktop usage. Without that filter, a third-party (Desktop 3P) deployment can see estimated spending in US dollars, provided the reports for the selected period contain cost estimates. The page offers this as an alternative to **Tokens**, under the name **Cost**.